Frost is forecast overnight, and an orchard-advice app pushes an alert to every grower it serves. Within seconds, hundreds of them ask its Claude-powered assistant what to cover first, and the Claude API starts answering with 429 errors. The developer checks the numbers and finds the organization well below its input tokens per minute (ITPM) and output tokens per minute (OTPM) rate limits.

The cause is a ramp limit, which caps how fast an organization's token usage on a model can grow. It looks at the speed of the increase, so spare room under ITPM and OTPM doesn't prevent the error. A burst of requests within a few seconds can count as a sharp increase too. Sending the alert to growers in staggered groups spreads the questions out and makes the rise in usage more gradual.